Forty-five minutes is the time listed for Claude Academy's course on shifting a team from single-player AI (AI used as a task assistant) to multiplayer AI (humans and agents on one team). That time covers a course of 5 lessons, and learners also get 1 quiz and a completion badge. The course is currently marked Beta, and its name is "Building Effective Human Agent Teams".